Priya has inherited a scheduled agent from a colleague who changed teams, and she wants to know what the agent is told the moment each run begins. Her team uses the Anthropic Terraform provider (`anthropics/anthropic`), which is in public beta. Its `anthropic_beta_deployment` data source reads a deployment, meaning a configured instance of an agent bound to everything needed to run it autonomously.

The attribute she needs is `initial_events`, a read-only list of the events sent to each session immediately after creation. Its nested schema has three read-only attributes: `system_message`, `user_define_outcome` and `user_message`. She looks the deployment up by its identifier and outputs the list:

```hcl
data "anthropic_beta_deployment" "inherited" {
  deployment_id = var.deployment_id
}

output "startup_events" {
  value = data.anthropic_beta_deployment.inherited.initial_events
}
```

Because `initial_events` is read-only, the data source lets her inspect these events, not set them.